`ttlMs: null` in a webhook subscription request may be granted as no expiry under SEP-3415, the Model Context Protocol (MCP) Events Extension (created 2026-10-05, status Final).

```
ttlMs: null
```

The client only suggests the TTL (time-to-live), so the server decides whether to grant it. A server that does grant no expiry takes on three obligations: durable state, failure-based collection, and no expectation of an unsubscribe.